Priya is debugging a finance assistant that makes six nearly identical lookups in one reply. Her logs print only the tool's name, so she cannot tell the requests apart.

Each tool use block in a Claude API response carries enough detail to separate them. A tool use block is the part of the message in which a tool call is requested. In the Claude Cookbook tutorial on Programmatic Tool Calling (November 24, 2025), run with claude-sonnet-4-6, the displayed response shows four things per block: the tool name, a unique ID starting with `toolu_`, the caller, and a JSON input. One block reads:

```
Tool Use: get_custom_budget
├── ID: toolu_013oegKwjvToLwEW1daDD8av
├── Caller: model (direct)
└── Input:
    └── {
          "user_id": "ENG001"
        }
```

The next block names the same tool but has a different ID and the input `ENG003`. Logging the ID and input beside the name resolves Priya's ambiguity.